**All our infrastructure sits outside us-east-1. Can I point the EFS bucket stack at whichever region I like?**

Only if it matches the Claude Console. An Enterprise Frontier Safeguards (EFS) bucket in any region other than the one entered in the Console fails "Test setup". The command uses `us-east-1`; when the Console shows another region, put that one in its place. Deploy the Console's CloudFormation file unmodified, as a single stack:

```bash
aws cloudformation deploy --stack-name anthropic-storage-<RoleDigest value> \
  --region us-east-1 --template-file <this file> \
  --capabilities CAPABILITY_NAMED_IAM \
  --parameter-overrides OrganizationId=... BucketName=... RoleDigest=...
```

`RoleDigest` is the 20-character value that makes the stack's role names its own. The Console's version of the command has your values filled in and may add options. Once the deploy finishes, press "Test setup" in the Console.